A fitness-coaching chatbot has just had its early conversation summarized. The developer now holds three pieces: the summary, two recent exchanges that were set aside, and a fresh question from the user. In what order do they go to Claude?

With keep-tail compaction on the Claude API (beta, select models, header `compact-2026-09-04`), older turns are summarized and recent ones are resent verbatim. The next request sends the returned compaction block, which is the summary, first. The kept turns come second, exactly as they were. The new `user` message comes last.

In Python, where `summary` is the compaction response and `recent` lists the kept messages:

```python
history = [{"role": "assistant", "content": summary.content}, *recent]
history.append({"role": "user", "content": question})
```

This `history` becomes the `messages` of the next `client.beta.messages.create` call, which also passes `betas=["compact-2026-09-04"]`.